By mid-afternoon, the operator of a ticket-resale listing checker wants proof that the caching change deployed at noon is paying off. The company uses the Claude API through a Console organization, and she wants both token counts and dollars for morning versus afternoon.

Tokens and dollars come from different places. For a same-day token comparison, a Console organization can read `usage_report/messages` with hourly buckets, using it for both the morning and the afternoon side.

Today's dollars appear in no legacy report. She reads them from `/analytics/cost`, and only once its `data_refreshed_at` covers both sides of the comparison.

Each comparison stays within one API, with one bucket width and both ends on bucket boundaries. Tokens for the morning from one endpoint set against an afternoon figure from the other would break that rule.